**Google Ads by Markifact: An Overview**

Google Ads by Markifact is a plugin in the Claude marketplace for working with Google Ads from inside Claude. Markifact makes it, and the marketplace files it under two categories, Marketing and APIs. Its stated purpose has three parts: creating, managing and reporting on Google Ads.

Markifact's listing credits this work to a tool that it calls its Google Ads MCP, and the description lines up with those three parts. For creation, Markifact says the MCP builds Search campaigns, Performance Max campaigns and responsive search ads. For management, the company says it handles budgets, bids, keywords and negatives. For reporting, it runs both reports and audits. The listing attaches one condition to all of this, in the words "Every change waits for your approval."

The plugin bundles four components. The first is a connector named Markifact, which connects to api.markifact.com. The other three are skills, each of which covers a particular kind of task and states when it should be used. Their names are getting-started, google-ads and google-ads-audit.

In the marketplace, every such listing detail sits beside a developer tier, and the tier shown for Google Ads by Markifact is Verified. The marketplace defines the label in terms of the developer: Verified plugins come from developers whose identity Anthropic has verified. For this plugin, that developer is Markifact.